**Annotated system prompt: a bicycle repair help chat on Claude Opus 5**

A bicycle shop runs a multi-turn help chat on Claude Opus 5. Its system prompt is long because it carries repair guides and parts lists. The skeleton below marks the parts that deal with response length.

```text
[role and shop policies]

Keep responses focused, brief, and concise. Keep disclaimers and caveats short, and spend most of the response on the main answer. When asked to explain something, give a high-level summary unless an in-depth explanation is specifically requested.

[repair guides and parts lists]

<tone_preference>
Keep outputs reasonably concise.
</tone_preference>
```

*Note 1: why the length paragraph exists.* Left to its defaults, Claude Opus 5 gives users longer replies than earlier Opus models did. Length has to be requested in the prompt, and a few sentences are enough to be effective.

*Note 2: what the paragraph asks for.* It sets three expectations: replies stay brief, caveats take little space next to the main answer, and explanations stay high-level unless the customer specifically asks for depth. A rider who asks why a chain skips should get a summary, and can request the detailed version.

*Note 3: the reference material.* Claude Opus 5 has a context window (the amount of text it can work with at once) of 1M tokens. That figure is the default and also the maximum. The model follows instructions, calls tools and reasons consistently from one end of the window to the other.

*Note 4: the closing block.* In a long system prompt, the main conciseness instruction is paired with a short reminder placed near the end. The `<tone_preference>` block serves as that reminder. It accompanies the full paragraph and does not replace it.